**Could someone paste a minimal working request for the Claude Messages API on version 2026-10-21?**

First week with this API. I want a smoke test from the terminal before I write any application code.

**Answer:** With your key in the `ANTHROPIC_API_KEY` environment variable, run:

```bash
curl https://api.anthropic.com/v1/messages \
  -H "x-api-key: $ANTHROPIC_API_KEY" \
  -H "anthropic-version: 2026-10-21" \
  -H "content-type: application/json" \
  -d '{
    "model": "claude-opus-5-6",
    "max_tokens": 1024,
    "messages": [{"role": "user", "content": "Hello, Claude"}]
  }'
```

Three headers go with the request: `x-api-key` carries your key, `anthropic-version` selects API version `2026-10-21`, and `content-type` declares the body as JSON. The body names the model (`claude-opus-5-6` here), sets `max_tokens` to 1024, and holds one user message. The endpoint is `https://api.anthropic.com/v1/messages`.